A developer adding the Zoom Meeting SDK to the Android side of a React Native app needs a Gradle dependency line. The partner-built Zoom plugin, kept in the anthropics/knowledge-work-plugins repository on GitHub, offers one in the Android setup notes of its React Native Meeting SDK skill, taken from the SDK package example:

```gradle
implementation('us.zoom.meetingsdk:zoomsdk:6.7.2')
```

This line is described as representative only, and the plugin's advice is to check it every time against the React Native, Gradle and Kotlin compatibility matrix of the app being built.